Running Claude Opus 5.5 at `low` instead of its default `medium` shortened the typical task and lowered the score on three benchmarks that Anthropic measured. Effort is the parameter for thinking, tool calling, and self-verification.

| Benchmark | Time at `low` | Score at `low` | Attempts per task |
| --- | --- | --- | --- |
| DRACO | 84% less | 13.3 points lower | 3 |
| HLE | 30% less | 3.4 points lower | 3 |
| Internal physics problems | 47% less | 14.0 points lower | 4 |

The largest time saving and the largest score loss came on different benchmarks.